**Avoiding session name clashes and controlling inbound messages in Claude Code**

Two live interactive sessions on the same machine could no longer share a name once Claude Code reached version 2.1.232. A clash at start or at rename is resolved by assigning a variant in the form `name-word-word`, with a notice to the user. For deciding what happens to messages arriving from other sessions (accept, hold or refuse), that version introduced a `/config` row titled "Messages from your other sessions", alongside another new row, "Dialog expiry".